**Comparing a set of photos or a sequence of stills**

Say an application sends ten product photos in one request and wants the label text from each, or it holds a short clip and needs a description of what happens. For the clip, the first step is to split it into individual frames. Both jobs then involve several images in context at once, which is exactly the situation where the vision gains over previous Claude models show up most. The models with those gains in image processing and data extraction are Claude Opus 4.5 and Claude Opus 4.6.